**Q: When someone clicks inside an MCP app widget, I gather their choice goes back into the chat as a user message. Have I got that right?**

For the picker and confirm templates in the `build-mcp-app` skill, yes. These templates, from the `mcp-server-dev` plugin in anthropics/claude-plugins-official, report the user's action by calling `app.sendMessage` on the widget's `App` instance from `@modelcontextprotocol/ext-apps`. The message has `role: "user"` and a `content` array holding one text block. The picker sends `Selected: ${it.id}` for the clicked item, while the confirm dialog sends "Confirmed." or "Cancelled." The confirm button's handler looks like this:

```js
document.getElementById("confirm").addEventListener("click", () => {
  app.sendMessage({ role: "user", content: [{ type: "text", text: "Confirmed." }] });
});
```